**Web tools return nothing at all in a cloud environment**

If a Claude Managed Agents agent gets no search results and no pages from any site, check whether its cloud environment uses `limited` networking with an empty host list. Since October 7, 2026, that combination leaves both `web_search` and `web_fetch` with nothing to return. With a partial list, searches omit unmatched hosts and fetches to them yield `url_not_allowed`. Environments that are self-hosted or set to `unrestricted` are unaffected. The list that governs this is `allowed_hosts`.